Gyms subscribe to a membership-management product whose assistant runs on Claude. The vendor offers Enterprise Frontier Safeguards (EFS) to those gyms, and their traffic goes through one organization. A second organization hosts the vendor's internal prototypes. A developer writing one help page on logs of Anthropic staff views asks whether it can describe both the same way.

It can't. The logs come from Access Transparency, which records someone at Anthropic viewing data as `anthropic_access` events in the Compliance API Activity Feed. When you offer EFS to your customers, different Access Transparency rules apply, and they apply only in the organization that carries your customers' traffic.

The prototype organization isn't subject to those different rules, so the page needs a separate part for each organization. This holds on Claude Platform, Claude Models on Google Cloud (Anthropic managed), and Claude Platform on AWS.